`authorization_token` is an optional field on a `github_repository` resource, the entry that mounts a repository in a Claude Managed Agents (beta) session. It holds the GitHub token used both to clone the repository and to push to it. API responses don't echo the value. Java and PHP call the field `authorizationToken`, while C# and Go call it `AuthorizationToken`. In Python:

```python
{
    "type": "github_repository",
    "url": "https://github.com/org/repo",
    "authorization_token": "ghp_your_github_token",
}
```